## Design note: which Claude Code version changes MCP diagnostics

Three Claude Code releases affect how an MCP problem looks, so a support checklist should ask for the installed version early.

**v2.1.248: rejected helper credentials.** A `headersHelper` is a command that can supply a server's `Authorization` header. Earlier releases still ran OAuth discovery for such a server, and a user could get `Incompatible auth server: does not support dynamic client registration` when the real trouble was a credential that the server had refused. On a pre-v2.1.248 install, that text from a helper-based server is a reason to inspect the helper's output.

**v2.1.281: `bareElicitationCapability`.** Servers on Java MCP SDK 0.11.0 through 0.17.0 reject the elicitation capability that Claude Code declares when connecting. Teams that can't upgrade the server yet can put `"bareElicitationCapability": true` in that server's configuration entry and restart Claude Code, after which `/mcp` reports it as connected. Stdio, `sse`, `http`, and `ws` entries all take the field, but only from v2.1.281 onward, and it should come out after the server upgrade.

**v2.1.283: unconfirmed config writes.** Before this release, `claude mcp add`, `claude mcp add-json`, and `claude mcp remove` claimed success even when the change to `~/.claude.json` couldn't be confirmed. Current releases say so. An add to the `user` or `local` scope whose result can't be read back prints `MCP server "example" may not have been saved`, with the cause, such as `EACCES: permission denied`, in parentheses after `to confirm the change`. That message leaves both outcomes open: the entry may or may not have reached the disk.